Before his accounting firm adopts a new integration, Tomasz, its IT administrator, keeps an inventory of exactly what each one exposes to an AI assistant. The finance team wants to handle subscriptions and invoices by typing plain requests, so he needs the precise names to put in his spreadsheet.

The integration in question is the Zoho Billing MCP connector from the Claude marketplace, which enables AI assistants to interact with billing and subscription data using natural language. Its listing shows four tools:

- `ZohoMCP_executeTool`
- `ZohoMCP_getFeatures`
- `ZohoMCP_getSchema`
- `ZohoMCP_listTools`

All four names begin with the prefix `ZohoMCP_`. None is named after a single record type such as invoices or plans, although the connector can manage customers, subscriptions, invoices, payments, plans, and related billing records. Tomasz enters these four names in the Zoho Billing row of his inventory.